**Tracing a production error to the code behind it**

A message like `TypeError: Cannot read properties of undefined (reading 'sessionId')` at `src/auth/session.ts:47` says where a crash happened but not why. Pasting the trace into Claude Code, the coding agent from Anthropic, gets the explanation: the agent opens the referenced files, describes the cause, such as which value is undefined and how it got that way, and suggests a fix. A tidy trace is not required. Any log output that exists can be pasted instead, and the agent pieces the failure together from that context.